`programs` is the field of a Claude API `UserProfile` object that reports the profile's standing in each Anthropic program. Its `cyber` key covers the Cyber Verification Program, and its `efs` key covers Enterprise Frontier Safeguards. The field appears when the request sends no user-profiles beta header. Under `user-profiles-2026-09-04` and earlier beta headers it is absent, and the response serves `trust_grants` in its place. A user profile is the record of an end-user or company that a platform serves through the API.